In Claude Platform's Admin API, the service-account, federation-issuer and federation-rule endpoints accept a single credential: an access token with the `org:admin` scope. A Console Admin API key, a personal key or a service account key is not accepted on them. In a Claude Console organization, the same restriction covers sensitive actions by default, and inviting a member is one example of such an action.